**Q: I assumed Anthropic's clinical-trial-protocol skill only recognizes two kinds of primary endpoint, continuous and binary. Correct?**

Not quite; there is a third. The skill, in the anthropics/healthcare repository, sorts a primary endpoint into one of three types. Continuous endpoints are a mean change or score change, for instance mean change from baseline in systolic blood pressure. Binary endpoints are a proportion, success rate or response rate, such as the proportion of participants achieving treatment success. Time-to-event endpoints cover survival or time to progression. The skill remarks that time-to-event is not commonly the primary endpoint in Phase 2/3 trials, though it is possible.